Devin, Cognition's AI software engineer, is judged on a concrete outcome, according to CEO Scott Wu. In a Q&A with Anthropic, Wu described real-world success as a three-step sequence: "a well-scoped ticket comes in, the agent ships it, the PR gets merged." A PR is a pull request, the proposed code change. Wu said this is the bar that Cognition's customers hold the company to.